When a third-party API changes its version or response schema, an integration needs to catch breaking changes early, work with several versions at once, and translate between old and new response formats. Schema validation serves the first need, versioned clients the second and adapter layers the third. All three practices are recommended in Anthropic's article "How to integrate APIs seamlessly," dated October 27, 2025.